Ending `subject_prefix` with `*` opens Claude API access to each workload whose SPIFFE ID shares that prefix. With Idira Secure Workload Access, this matters most when a pod or container name comes before the end of the ID: the `*` goes at the name's position, and the prefix says nothing about the segments that follow. To have the Workload Identity Federation rule verify the rest of the ID, add a `condition`.